MCP is the means by which Claude Code connects to a team's existing systems, as taught in Anthropic's "Claude Code: Foundations" webinar. The examples the webinar names are Jira, GitHub and internal databases. This topic belongs to the part of the session about scaling Claude Code from one agent to a fleet.